# Backlog triage: which requests belong to the Anthropic Admin API?

A platform team with a Console organization sorted six feature requests for its internal tool. Its yardstick was the purpose of the Admin API, which manages the Anthropic organization itself. The API is served at `https://api.anthropic.com/v1/organizations/*`, appears as `client.beta.organization` in all SDK releases from August 26, 2026 on, and appears as `ant beta:organization` in the `ant` CLI.

**"Invite new hires and add them to a workspace."** Accepted. Invites, members and roles, workspaces and workspace members are all Admin API territory.

**"List our API keys and rate limits."** Accepted. API keys and rate limit reports are covered, along with service accounts, workload identity federation and customer-managed encryption keys.

**"Have Claude write a weekly summary."** Routed elsewhere, since the Admin API does not send messages.

**"Keep a profile for each of our end customers."** Routed elsewhere too. User Profiles is a separate API.

**"Chart usage and cost."** Accepted, with a choice to make. The Usage and Cost Analytics API is in the SDKs at `client.beta.organization.analytics.usage` and `.analytics.cost`, and it serves Console as well as Claude Enterprise organizations. The older `GET /v1/organizations/usage_report/messages` and `GET /v1/organizations/cost_report` remain supported as legacy reports, but the SDKs omit them and they need raw HTTP. The team picked the first route to stay inside the SDK.

**"Put a spend limit on each workspace."** Parked. `client.beta.organization.spend_limits` is a Claude Enterprise endpoint, called with a scoped key created in claude.ai. An early-access preview lets some Console organizations use their admin credential to set, read, list and delete spend limits on the organization and its workspaces, so the request waits until the team knows whether its organization is among them.